**Error codes of the beta Organization API**

The Claude API's beta Organization API reference documents seven error codes, and each one is returned with HTTP status 400:

- `approval_required`
- `human_review_not_available`
- `invalid_tag_value`
- `legal_attestation_required`
- `organization_not_eligible`
- `report_page_too_large`
- `too_many_report_groups`

Every code has its own `details` object that carries the `error_code`. For `invalid_tag_value`, that object is `BetaInvalidTagValueErrorDetails`:

```
details: BetaInvalidTagValueErrorDetails
  error_code: "invalid_tag_value"
```